Amara maintains an internal dashboard that lets staff edit Claude API environments. Her company has both cloud and self-hosted ones, and she has started writing two separate parsers for the reply to an edit.

One top-level shape covers both. The Claude API's beta Update Environment method, `POST /v1/environments/{environment_id}`, returns a `BetaEnvironment` object, the unified resource for cloud and self-hosted environments. Its fields include `id`, `type`, `name`, `description`, `metadata`, `config`, `scope`, `archived_at`, `created_at` and `updated_at`. A 200 response looks like this, with `config` left out for brevity:

```json
{
  "id": "env_011CZkZ9X2dpNyB7HsEFoRfW",
  "archived_at": null,
  "created_at": "2026-03-15T10:00:00Z",
  "description": "Python environment with data-analysis packages.",
  "metadata": {},
  "name": "python-data-analysis",
  "type": "environment",
  "updated_at": "2026-03-15T10:00:00Z",
  "scope": "organization"
}
```

The top-level `type` is `"environment"`, while a value such as `"cloud"` appears inside `config`.